**The supervisor process**

The supervisor is a separate process that runs Claude Code background sessions, the conversations you dispatch from agent view (`claude agents`, research preview). Because the supervisor hosts them, they need no open terminal to make progress. Closing agent view, closing your shell, or starting a new interactive session leaves dispatched work running. Shutting down the machine does stop running sessions.